**The 20-message limit between sessions**

Twenty messages is how many one session may send to a user's other sessions before pausing until that user types again. The earlier figure was 10, and the increase shipped in Claude Code version 2.1.321. The changelog states this limit for one kind of session in particular, a session running in the Code tab of Claude Desktop.